**Decision guide: choosing a skill in Reddit Ads Optimizer – Automations.app**

Reddit Ads Optimizer – Automations.app is a Claude marketplace plugin made up of skills for Reddit advertising. The guide below matches four common questions to the skill whose marketplace description fits each one.

**"What should this campaign aim for, and how do I test it?"**
Use `reddit-ads-objectives-experiments`. It chooses a measurable Reddit Ads objective and drafts a one-variable comparison, meaning a test in which a single element differs between versions.

**"Which parts of Reddit should the ads reach?"**
Use `reddit-ads-community-targeting`. This skill maps Reddit communities, interests and keywords to hypotheses. The listing attaches two limits to it: it works without scraping, and it does not infer personal traits.

**"What happens after someone taps the ad on a phone?"**
Use `reddit-ads-landing-page`. Its review covers mobile ad destinations, promise match (whether the destination matches what the ad promised) and conversion friction (whatever gets in the way of a visitor converting).

**"How is the budget being delivered, and is additional spend still efficient?"**
Use `reddit-ads-budget-pacing`. It looks at Reddit Ads delivery and marginal efficiency, and it does so without changing spend.

Put briefly, a question about goals and tests goes to the objectives skill, a question about audiences goes to the targeting skill, a question about the mobile destination goes to the landing-page skill, and a question about delivery and spending goes to the pacing skill.